The `max_tokens` parameter has an extra job when threshold compaction (beta) is enabled on a Claude Messages API request: it limits the length of the summary that replaces older context. The same setting is spelled `maxTokens` in the Java and PHP SDKs and `MaxTokens` in the C# and Go SDKs. If the limit is too low, the summary can be cut off or missing. The API returns no error in that case.